**The `description` field in `SKILL.md`**

`description` is a field in the frontmatter of an Agent Skill's `SKILL.md` file, the block between `---` lines at the top. It tells the agent when to use the skill, and the agent relies on it to decide whether to activate the skill. The dice-rolling skill `roll-dice` states both what it does and which requests call for it:

```yaml
description: Roll dice using a random number generator. Use when asked to roll a die (d6, d20, etc.), roll dice, or generate a random dice roll.
```